# Decision guide: is a Claude Opus 5 workload ready for Claude Fable 5.2?

**What is your data retention arrangement?** Settle this first. Claude Fable 5.2 needs 30-day retention. A legacy zero data retention (Legacy ZDR) arrangement covers Claude Opus 5, but it excludes Claude Fable 5.2 unless Anthropic gives express authorization. Without 30-day retention on the organization or workspace, the Claude API replies with a 400 `invalid_request_error`.

**Do your size limits still hold?** They do. Both models share a 1M token context window, 128k max output tokens and a 512-token minimum for prompt caching. Messages API and tool use patterns, mid-conversation system messages, and the limits on prefill and sampling parameters also match.

**Where does your spend go?** Input rises from $5 to $8 USD per million tokens and output from $25 to $40, while prompt cache reads fall from $0.50 on Claude Opus 5 to $0.20 on Claude Fable 5.2. Fast mode moves from $10 input and $50 output to $16 and $80, which is also the Claude Mythos 5.2 fast mode price on the Claude API.

**Do you use fast mode, and where?** For Claude Fable 5.2:

- **Claude API, Messages API:** keep `speed: "fast"`. The `fast-mode-2026-02-01` beta header, which the Claude Opus 5 research preview needs, is optional. Claude Mythos 5.2 doesn't need it either.
- **Claude Models on Google Cloud (Anthropic managed or Google managed):** send `speed: "fast"`. On Google managed, pricing comes from Google Cloud.
- **Microsoft Foundry, deployments hosted on Anthropic:** call a `claude-fable-5-2-fast` deployment and send no `speed`.
- **Claude Managed Agents, or wherever the model has no fast mode:** remove `speed: "fast"`.